**Q: I expected the results of my beta message batch to come back as a `Page`, like `list` does. Why doesn't the type match in Rust?**

Batch results use a different wrapper. In the Anthropic Rust SDK, `client.beta().messages().batches().results(BatchResultsParams)` sends `GET /v1/messages/batches/{message_batch_id}/results`, and awaiting it returns a `JsonlStream<BetaMessageBatchIndividualResponse>`. That is a JSONL (JSON Lines) stream whose items are individual batch responses.

```text
results(BatchResultsParams)
  GET /v1/messages/batches/{message_batch_id}/results
  -> JsonlStream<BetaMessageBatchIndividualResponse>
```

The `Page` type appears on the neighboring `list(BatchListParams)` method, which returns `Page<BetaMessageBatch>` and lists the batches themselves. Write your results code against `JsonlStream`, with `BetaMessageBatchIndividualResponse` as the item type.